An inventory-reconciliation agent for a bookstore chain copies its previous request body, adds one field asking for a summary, and sends it. The copied body still contains `context_management`.

That combination is not allowed. On the Claude API, the on-demand `compaction` field (beta `compact-2026-09-04`), which asks for a signed summary block of the messages sent, must not share a request with `context_management`. Remove the latter when building the compaction request, as in this Python snippet:

```python
body = dict(previous_body)
body.pop("context_management", None)
body["compaction"] = {"type": "summarize"}
```

The model, `system`, `tools`, `thinking` and `messages` stay as the earlier request had them. While cleaning the copy, also remove `output_config.format`, `stop_sequences` and a `tool_choice` of type `any` or `tool`, since the API rejects a compaction request that carries them.